To learn which participant a piece of Zoom Realtime Media Streams (RTMS) media came from, an app reads `metadata.userName`, found in the third of three callback arguments, `(data, timestamp, metadata)`. That signature is shared by audio, transcript, chat and screen share, as the Zoom plugin for Claude's RTMS quickstart shows:

```javascript
client.onChatData((data, timestamp, metadata) => {
  console.log(`[Chat] ${metadata.userName}: ${data}`);
});

client.onScreenShareData((data, timestamp, metadata) => {
  console.log(`Screen share from ${metadata.userName}`);
});
```

Together with `onAudioData` and `onTranscriptData`, these are the media callbacks on the client of the `@zoom/rtms` SDK.